**How to finish an alts-brief read inline**

In the alts-brief skill of Anthropic's Claude for Financial Advisors plugin, platform reads normally go to the `source-extract` subagent. These are the steps the skill gives Claude for doing one itself.

1. Confirm that an inline read is allowed. It is allowed only if the dispatch errored, was refused at the concurrent-subagent limit, returned `CANNOT CALL`, or is still out when the turn would otherwise end. It never replaces or precedes a dispatch, and it is never a name check. Keep the platform, tools and schema unchanged.
2. Before the first call, list the provider directory:

```
${CLAUDE_PLUGIN_ROOT}/providers/
```

If a folder there is named for the platform, read every file in it and follow it for the whole read.

3. If the platform answers in prose, ask a single question that names every field.
4. If fields are missing and the answer returned a session or conversation id, ask once more on that id, naming only the missing fields. Without an id, ask nothing further.
5. Stop there. Do not open a new conversation, do not put two questions at once in one conversation, and do not send a second follow-up. A field still unstated is not available.
6. Fill a field only with a figure that the platform labels as that field. Where it does not hold the field, quote its words and do not convert them into a number.
7. Put the result into the brief as a returned block would go in.

The provider file wins over these rules on question wording, on how many calls a conversation takes, and on a reply an answer needs. It never changes which household is read.